**Where can a paused Claude turn be continued?**

Microsoft Foundry, Claude Platform on AWS, the Claude API, and Claude Models on Google Cloud in its Anthropic managed and Google managed forms all let you continue a paused turn, in beta. Amazon Bedrock does too, except in AWS GovCloud. Amazon Bedrock (bedrock-runtime) shares the beta status and the GovCloud exclusion, and it requires InvokeModel because Converse isn't supported. The capability is named Resumable Messages.